**Stale groups in Prometheus for Claude apps gateway sessions**

If every Claude Code data point shows a developer's old groups after a group change, the OpenTelemetry Collector's Prometheus remote write exporter may have `resource_to_telemetry_conversion` enabled. Terminal sessions signed in through the Claude apps gateway keep old groups on the resource until restart, and that option copies them over the data point's `user.groups`. Removing the attribute from the resource before the exporter restores the correct `user_groups` label. List this `resource` processor, `resource/drop-user-groups`, in the metrics pipeline's `processors`:

```yaml
processors:
  resource/drop-user-groups:
    attributes:
      - key: user.groups
        action: delete
```